A tutoring company has a Go backend and a Ruby backend, both streaming Claude's explanations to students. Logs show that some answers that stop partway get finished by a backup model, while others end in a refusal. The team suspects a language difference.

For refusals partway through, the language is not the cause. The client-side refusal fallback middleware (beta) retries refused requests on listed models, and on streams its decision turns on the credit token that a refusal may carry. With a token, the Python, TypeScript, C#, Go, Java, PHP and Ruby SDKs all retry. Without a token, a refusal partway through the stream goes back to the caller in all seven. The app needs its own handling for that case. Ruby users should also check the `betas` option: its default is `fallback-credit-2026-07-01`, and an empty list leaves refusals with no token.